Which message, which rules and why: a moderator reviewing batch results from the Claude API needs those answers for each flagged comment. The JSON format in Anthropic's batch content moderation prompt gives them one field each:

```
{
  "id": <message id>,
  "categories": [list of violated categories],
  "explanation": <Explanation of why there's a violation>
}
```

One such entry is requested per message that contains a violation. The entries form an array, and the reply object stores that array under its single top-level key, `"violations"`.